Conversation history for a request in a Message Batch is written as a list of objects, each with a `role` and `content`, capped at 100,000 in a single request. Two `user` entries in a row, or two `assistant` entries in a row, are merged into one turn, and Claude models are trained to operate on turns that alternate. On the beta `POST /v1/messages/batches` endpoint, this list is the `messages` field of `params`:

```json
[
  {"role": "user", "content": "Hello there."},
  {"role": "assistant", "content": "Hi, I'm Claude. How can I help you?"},
  {"role": "user", "content": "Can you explain LLMs in plain English?"}
]
```